Every week, Dana loses time hunting for old supplier messages because she can't remember the exact words to search for. She writes code on the side and wonders what an assistant that looks through her mailbox on her behalf would look like.

The Email Agent demo in Anthropic's Claude Agent SDK demos repository is an example of that idea. It is an IMAP email assistant that can display your inbox, perform agentic search to find emails, and provide AI-powered email assistance. After cloning anthropics/claude-agent-sdk-demos, Dana moves into its directory and follows the README there:

```bash
cd claude-agent-sdk-demos
cd email-agent
```

Two cautions apply. The Email Agent is still in development, and like all the demos in the repository it is meant for local development only, not for production deployment or use at scale.